The `index` attribute on a `<document>` tag numbers each file in a multidocument prompt template for current Claude models, including Claude 4.6 and later models and Claude Haiku 4.5. The numbered elements nest inside `<documents>`, double-brace placeholders such as `{{ANNUAL_REPORT}}` mark where variable text goes, and the analysis request is written underneath the whole block.

```xml
<documents>
  <document index="1">
    <source>annual_report_2023.pdf</source>
    <document_content>
      {{ANNUAL_REPORT}}
    </document_content>
  </document>
  <document index="2">
    <source>competitor_analysis_q2.xlsx</source>
    <document_content>
      {{COMPETITOR_ANALYSIS}}
    </document_content>
  </document>
</documents>

Analyze the annual report and competitor analysis. Identify strategic advantages and recommend Q3 focus areas.
```